Claude Code managed settings on the device, either a `managed-settings.json` file or an OS-level Claude Code policy, can set `HTTPS_PROXY`, `HTTP_PROXY` or `NO_PROXY` in the `env` block. In Claude Desktop on 3P, version 1.44121.1 or later, those values apply to the agent (the Claude Code engine) in the Claude and Code tabs. They take precedence over what the app would have supplied, one variable at a time.

```json
{
  "env": {
    "HTTPS_PROXY": "http://proxy.example.com:8080"
  },
  "parentSettingsBehavior": "merge"
}
```

A device's first managed settings need `parentSettingsBehavior`; existing settings should keep that key as it is.